**Q: Passing my `anthropic.SearchResultBlockParam` straight into `anthropic.NewUserMessage` isn't working. What step am I missing?**

It needs the union wrapper. In the Anthropic Go SDK, you place a search result (a `search_result` block of your own retrieved text for Claude) in a user message by taking a pointer to the struct and setting it as the `OfSearchResult` variant of `anthropic.ContentBlockParamUnion`. That union is what goes into `anthropic.NewUserMessage`, and other blocks such as `anthropic.NewTextBlock(...)` can sit beside it.

```go
hit := anthropic.SearchResultBlockParam{
    Source:    "https://docs.example.com/billing",
    Title:     "Billing",
    Content:   []anthropic.TextBlockParam{{Text: "Invoices are emailed on the first of the month."}},
    Citations: anthropic.CitationsConfigParam{Enabled: anthropic.Bool(true)},
}

msg := anthropic.NewUserMessage(
    anthropic.ContentBlockParamUnion{OfSearchResult: &hit},
    anthropic.NewTextBlock("When do invoices go out?"),
)
```

Note the `&` in front of `hit`.